A hotel concierge chatbot connects to a dozen partner services, each an MCP server with a label chosen by whoever added it. Some labels are long, and one has accented letters. Ahead of a move from Claude Opus 5.5 to Claude Opus 5.6, the developer starts writing a pattern check from guesses about which labels are legal.

A test request answers the question directly. With the MCP connector, which attaches the servers named in `mcp_servers` to a request, Claude Opus 5.6 rejects some server names. Short names built from ASCII letters, digits, hyphens, and underscores, such as `example-mcp`, are fine as they are. For any other name, send a test request to `claude-opus-5-6` with that server declared. If the name fails, the 400 error gives the naming rules, and the developer can choose a replacement that follows them.